Devraj, a product manager for a line of kitchen appliances, searches customer feedback for "overheating" and finds a handful of entries. He suspects that many more people described the same problem as "too hot to touch" or "smells burnt", so he keeps a growing list of synonyms and searches for each one.

His company stores that feedback in Databricks, so the Databricks AI Search Server connector for Claude suits the job. AI Search (formerly Vector Search) consists of semantic search indexes built on an organization's documents and datasets. Claude uses these indexes to find content by meaning, even when the exact keywords don't match. With the feedback indexed and the connector added, Devraj can ask Claude for complaints about heat problems in his own words. The same approach is particularly useful for contracts, research reports, and technical documentation, where similar concepts are expressed in different ways.